**Q: What's the right way to score a Claude agent that edits files and writes to a database? Its final message says it succeeded.**

Score the end state, not the transcript or the agent's claim. Run each task in a disposable workspace, then have code inspect what the agent left behind:

- tests pass
- the diff applies cleanly
- the expected files, rows or values are present
- nothing off-limits was touched
- step and tool-call counts are within budget

For an agent that acts on an environment, the environment is the answer. These programmatic checks form the core of the grader, and a model-based judge is layered on only for matters of taste that code can't see.